Effort is a setting to state explicitly on Claude Opus 5.6 when Messages API code comes from Claude Opus 5, 4.8, 4.7, 4.6, 4.5, Claude Sonnet 5.5, or Claude Sonnet 5. A separate step covers those models plus Claude Opus 5.5 and 4.1: show progress and avoid timeouts if you stream summaries, use LiteLLM, or have a client that waits for text.